Wedia, a provider of digital asset management solutions, counted Claude's multilingual capabilities as a key factor, according to Anthropic's case study. Wedia's system can automatically generate image descriptions in over 20 languages, which better serves its multinational enterprise clients. CTO Olivier Grenet said, "Claude allows all this information to be brought together in several languages," and he noted that captions and metadata are translated automatically into multiple languages.